**Which form a piece of work takes in Claude Code**

Writing that people will go on editing or circulate belongs in a document, while an explainer, a visual piece or something interactive becomes an artifact page. An interactive explainer therefore ends up as a page, and a draft that a team keeps revising ends up as a document. Claude Code refined this split on October 26, 2026, when release 2.1.311 improved the Artifact tool.